**Q: After a fold in single-agent-loop-kit, which traces reveal side effects on neighbouring domains?**

Anthropic's single-agent-loop-kit names three groups to open after you fold a subagent, that is, after its knowledge becomes a skill and its API calls become tools of the main agent:

- tasks in domains that share a tool with the folded subagent, even if they passed
- any task that got worse
- any task listed under "Paths that changed" in the comparison that `compare.py` produces

Reading only the folded domain's tasks is not enough, because the main agent may use a newly gained tool to answer a neighbouring subagent's question itself and stop delegating to it.